**Q: I'm new to Claude Code and it's telling me `Your organization limits effort for <model>`, with my model's name filled in. Can I get around it by typing a higher level?**

No. That message means your organization has set a maximum effort level for the model you're using. Naming a higher level with `/effort` or `--effort` just runs at the cap, and the `/effort` picker won't list levels above it.

If your work needs the higher level, there are two steps. First, ask one of your organization's admins to raise the limit. Second, once they have done so, restart Claude Code. Because caps are set per model, tell the admin which model the message named.